# Worked Example: Scheduling Meetings on a Free Zoom Account

Suppose a script on a Free Zoom account creates meetings for one host, registers attendees and pulls a report. The figures below come from the rate-limits reference in the Zoom Plugin, a partner-built Claude plugin in Anthropic's knowledge-work-plugins repository.

**Step 1: find each endpoint's category.** Create Meeting is Medium, along with List Meetings, List Webinars, List All Recordings and Get Past Meeting Participants. Add Meeting Registrant is Light, as are Get A Meeting, Update A Meeting, Get Meeting Recordings and Delete Meeting Recordings. Get Daily Usage Report and List Devices are Heavy.

**Step 2: look up the Free limits.** Light calls may run at 4 per second up to 6,000 per day, Medium calls at 2 per second up to 2,000 per day, and Heavy calls at 1 per second up to 1,000 per day. The script uses no Resource-Intensive endpoints, which allow 10 per minute and 30,000 per day on Free.

**Step 3: apply the per-user limit.** A plan to create 150 meetings fits within the Medium cap of 2,000 per day, but it breaks a separate rule. Meeting and webinar create and update operations are limited to 100 per day per user, counted over all Meeting/Webinar IDs that the user hosts. The remaining 50 meetings wait for the reset at 00:00 UTC.

**Step 4: apply the registrant limits.** Although Add Meeting Registrant is a Light endpoint, additions are capped at 3 per day per registrant. Status updates are capped at 10 per day per registrant. These two counters also reset at 00:00 UTC.